**What inter-agent mail looks like to the receiving agent**

Teammates' messages reach an agent under one header, each wrapped in a tag that names its sender:

```
[Messages received while you were working:]
<agent-message from="lead">
Report what you have so far.
</agent-message>
```

In the Claude Cookbook's Python recipe on multi-agent teams under latency pressure and budgets, this text is produced by `drain(name)`, a method of the `Hub` object that stores a run's inboxes. Calling it also clears that agent's inbox and resets its `asyncio.Event`. With nothing waiting, the result is `""`, so no header appears.